A data science lead has pitched the idea of using AI to build on her team's predictive models three times, and each time the executives look puzzled. Eric Pace, Head of AI at Cox Communications, met the same reaction. In Anthropic's Q&A with Cox, published June 25, 2026, he said that when people are told machine-learning models are going to be extended, "they ask what you're even talking about." His method was repetition with fresh wording: "So you tell the same story a thousand times, you get Claude to help you rewrite it, and you have the conversation once more." Pace also described the signal for moving on. Once the idea clicks in the room, ideas start flowing, and that is when he goes to build something together with those colleagues.